How long a token for a centrally authorized Claude connector lasts, and how its lifecycle is handled, is managed by the connected authorization server. When the connector's identity source is IdP-managed, the organization's identity provider also takes part in managing tokens. This division of responsibility holds under Enterprise-managed auth, the connector authorization model for Claude Team and Enterprise plans.